Helix GenoSphere™ is described in its Claude marketplace listing as a growing research clinico-genomic dataset, that is, a dataset combining clinical and genomic information. The listing puts its size at more than 500,000 participants, each exome-sequenced (the exome being the protein-coding part of the genome). Those participants have linked longitudinal EHR data, where EHR stands for electronic health record. The Helix GenoSphere plugin brings this dataset directly into Claude.